**Asking before a destructive tool runs in a streaming tool runner**

Deleting files deserves approval first, yet an Anthropic Python SDK runner created by `client.beta.messages.tool_runner()` with `stream=True` and `run_tools_eagerly=True` would execute `delete_file` as soon as its call is written. The fix has two parts. During the stream, catch the start of the matching `tool_use` block and hold it. Afterwards, pass the held calls to your own `confirm` function and leave the loop on refusal, so the deletion does not happen. The two pieces are `runner.defer_tool_call()` and `runner.deferred_tool_calls`.

```python
for stream in runner:
    for event in stream:
        if event.type == "content_block_start" and event.content_block.type == "tool_use":
            if event.content_block.name == "delete_file":
                runner.defer_tool_call(event.content_block)

    held = runner.deferred_tool_calls
    if held and not confirm(held):
        break
```